Writing the failure branch for a script that fetches a Claude Tag Bundle's GitHub repositories, a backend developer started matching on raw response text to work out what went wrong. The Claude API's beta Get Bundle Repositories endpoint, `GET /v1/organizations/claude_tag/bundles/{bundle_id}/repositories`, offers a dedicated field for this. Its endpoint-specific code sits in the response body at `error.details.error_code`, so she parses the JSON and reads that path. A value found there could be `api_key_scope_missing` or `organization_level_scoped_api_key_required`, two of the four listed codes, all of which come with HTTP status 403.

Her branch also needs a fallback. Like any method of the Claude API, this one can return the general HTTP errors in addition to its own codes.